Build, attach, register, call: that sequence takes a Python program from no tracing to OpenTelemetry spans for its Anthropic SDK requests. You build a tracer provider, attach a span processor to it, register it, and then use an ordinary `Anthropic()` client. Timing matters for the third step, `trace.set_tracer_provider(provider)`, which has to run ahead of the earliest Claude API call you want traced.

```python
from anthropic import Anthropic
from opentelemetry import trace
from opentelemetry.sdk.trace import TracerProvider
from opentelemetry.sdk.trace.export import ConsoleSpanExporter, SimpleSpanProcessor

provider = TracerProvider()                                               # build
provider.add_span_processor(SimpleSpanProcessor(ConsoleSpanExporter()))  # attach
trace.set_tracer_provider(provider)                                       # register
client = Anthropic()                                                      # call from here on
```